An applicability brief can start drafting for every regulation dropped into a watch folder. Create Regulatory/Watch next to Regulatory/EU-AI-Act, give Claude access to Regulatory, and have Claude Cowork run a saved custom skill such as /applicability-brief on new files each weekday at 9am, with output going to a subfolder named for the regulation. Claude reaches a local folder only while the machine is on, awake and has the Claude desktop app open. This automation is a scheduled task, set up through a request to Claude or through Scheduled in the sidebar.